Nobody dictates a web address while driving. Users of a hands-free voice assistant built on `claude-opus-5-6` say things like "read me the pricing page for that parking app," and with only page retrieval configured, the page never loads.

The Messages API request needs two tools: web fetch and the web search tool. When a user names a specific resource without a URL, such as an article, a README, a pricing page or a documentation section, the model fetches it provided web search is also enabled, because it has to locate the resource first. Web fetch cannot open a URL that appears only in Claude's own output, but URLs from previous web search results are permitted. The developer keeps the `web_fetch` entry in the request's `tools` array and adds web search alongside it.